**What makes the Claude platform's beta Environments API reject my `metadata`, and how do I tell which part it disliked?**

Three kinds of problem trigger the rejection: `metadata` has too many keys, one of its keys or values is too long, or it uses a reserved key. In any of these cases the beta Environments API returns HTTP status 400 with the error code `invalid_metadata`. To find the cause, read the error message, because it names each problem. If your `metadata` has both an overlong value and a reserved key, for instance, the message identifies both.